**`CanStartRawRecording()` and `StartRawRecording()`**

`CanStartRawRecording()` is a method of `IMeetingRecordingController` in the Zoom Meeting SDK on Linux, and it checks whether raw recording may begin. The Zoom plugin's Linux reference obtains the controller from `m_pMeetingService->GetMeetingRecordingController()`. `StartRawRecording()` is called only when the check returns `SDKERR_SUCCESS`, and subscribing to raw data follows. Any other result means host, co-host or recording permission is needed.

```cpp
void CheckAndStartRawRecording() {
    IMeetingRecordingController* recordCtrl = 
        m_pMeetingService->GetMeetingRecordingController();
    
    SDKError canStart = recordCtrl->CanStartRawRecording();
    
    if (canStart == SDKERR_SUCCESS) {
        recordCtrl->StartRawRecording();
        // Now subscribe to raw data
    } else {
        std::cout << "Need host/cohost/recording permission" << std::endl;
    }
}
```